The session token is readable by the agent itself in the openshell-policy design (`anthropics/claude-quickstarts`), because the agent's shell runs as the worker's user. Being a child of the worker, the shell can also use the six routes of the base rule. Four are pinned to the agent's own session, which keeps them from reaching any other. The two work item routes, `work/*/heartbeat` and `work/*/stop`, are pinned only to the environment. On those two, the limit is the Claude Managed Agents API's check of the session token, not the sandbox policy.